**One stored history, a different request per model**

Your stored conversation and the request you send don't have to match. The code that picks the model, a router for example, should assemble each request from the stored history. Sometimes that means dropping certain messages and moving their instructions or tool changes into the request's top-level system prompt and tools, while the stored copy stays whole. This applies to `role: "system"` messages on Claude models that reject them; Claude Opus 4.7, for one, responds with a 400 error.